**`await next(e)`: acting after a tool runs**

`await next(e)` in a Claude Code mod's `tool.call` hook waits for the permission check and the tool, then gives the hook their result. The hook does its work and returns that same result, so Claude's view of the call is unchanged. A refused call has `deny` set on the result, and a failed one has `isError`. This JavaScript hook logs each `.mdx` file Claude changes:

```javascript
on('tool.call', { tool: ['Edit', 'Write'] }, async ($, e, next) => {
  const result = await next(e)
  const changed = !result.deny && !result.isError
  if (changed && e.file_path.endsWith('.mdx')) $.ui.log('Claude changed ' + e.file_path)
  return result
})
```